# Troubleshooting: `KeyError: 'workspace_id'` in a Claude API webhook handler (beta)

**Symptom.** A Python handler for the Claude API's beta webhooks processes session, vault, vault credential and memory store events without trouble, then fails on other `BetaWebhookEvent` payloads at this line:

```python
workspace = event["data"]["workspace_id"]
```

**Cause.** The four families that worked carry both `organization_id` and `workspace_id`. Events of the `user_profile.*`, `external_key.*` and `external_storage.*` families have `organization_id` but no `workspace_id` in their data.

**Affected event types and their fields.**

- `user_profile.enforcement_action_opened` and `user_profile.enforcement_action_resolved` report enforcement actions on user profiles. Their fields are `enforcement_action_id` (form `enac_...`), `user_profile_id` (the profile the action is on), `organization_id` and `id`.
- `user_profile.program_status_updated` (`BetaWebhookUserProfileProgramStatusUpdatedEventData`) has `user_profile_id` for the profile that triggered it, `organization_id` and `id`.
- `external_key.failed` means that an external key stopped working, and `external_key.recovered` means that it works again. Each has `external_key_id` (form `ekey_...`), `organization_id` and `id`.
- `external_storage.failed` means that the bucket of an External Storage failed Anthropic's check, and `external_storage.recovered` means that the bucket passes it again. Each has `external_storage_id` (form `estrg_...`), `organization_id` and `id`.

**Fix.** Read the workspace only for event types that define it:

```python
NO_WORKSPACE = ("user_profile.", "external_key.", "external_storage.")

data = event["data"]
organization = data["organization_id"]
workspace = None if data["type"].startswith(NO_WORKSPACE) else data["workspace_id"]
```

**A related trap.** The `id` in `data` does not stand in for the missing workspace. It is the ID of the resource named by the prefix of `type`, and it is deprecated, so use `user_profile_id`, `external_key_id` or `external_storage_id` to identify the resource.